**Q: I figured any `tool_use` block in Claude's response should be executed. When does a manual streaming loop in Python just stop instead?**

A block's presence isn't enough. After `response = stream.get_final_message()` and your checks for `pause_turn` and `schema_enforcement_failed`, gather the calls and exit without running anything in three cases: `stop_reason` is `"end_turn"`, it is `"refusal"`, or there are no `tool_use` blocks, as in a text-only answer.

```python
tool_uses = [b for b in response.content if b.type == "tool_use"]
if response.stop_reason in ("end_turn", "refusal") or not tool_uses:
    break
```

The refusal case is the one your assumption gets wrong. A Claude API refusal can cut a `tool_use` block off partway through its input, so tool calls in a refused response must not be run, even when `tool_uses` is non-empty.